Claude Meetings, Anthropic's beta for adding Claude to video calls, brings Claude into a call in one of two ways: someone adds it, or someone has auto-join on. Anthropic attaches a warning to both: "Before you add Claude or turn on auto-join, make sure everyone on your calls is OK with being transcribed."